**Q: We authenticate the Zoom Meeting SDK on Windows with a JWT. I assumed the result would arrive in `onLoginReturnWithReason`, but is that the right callback?**

It isn't. In the SDK's `IAuthServiceEvent` interface, the authentication result, meaning JWT token validation, is delivered to `onAuthenticationReturn`. The `onLoginReturnWithReason` callback delivers the login result with a fail reason, and it is for user login, not JWT. Their signatures are:

```cpp
void onAuthenticationReturn(AuthResult ret) override;
void onLoginReturnWithReason(LOGINSTATUS ret, IAccountInfo* pAccountInfo, LoginFailReason reason) override;
```

According to the Zoom plugin's guide in Anthropic's `knowledge-work-plugins` repository, with JWT auth only `onAuthenticationReturn` fires, and the interface's other methods are for user login. Those other methods still have to be implemented for the class to compile.